**Adding Claude Academy enrollments to a client that already handles Claude API errors. New parser needed? Anything special about throttling?**

Your parser carries over, since errors from `GET /v1/organizations/academy/enrollments` follow the standard Claude API error format. Throttling deserves attention, though. This endpoint has a limit of its own besides the Admin API's rate limit, and a 429 means that your organization sent too many requests.

On a 429, read the `retry-after` header, wait that number of seconds, and try the request again. Also send one request at a time: if your client normally runs calls concurrently, have it finish each enrollments request before it begins the next.